A developer who runs Claude Opus 4.6 on several platforms can reuse one model ID in five places: the Claude API, Claude Platform on AWS, Microsoft Foundry, Claude Models on Google Cloud (Google managed) and Claude Models on Google Cloud (Anthropic managed). In each of these five, the identifier to supply is this one:

```
claude-opus-4-6
```